**Reading a string field from frontmatter**

For string fields, the `plugin-settings` skill in Anthropic's plugin-dev toolkit for Claude Code uses a three-step bash pipeline on `FRONTMATTER`, the variable holding the YAML already extracted from a `.local.md` settings file. `grep` finds the line that starts with the field name, the first `sed` removes the key, and the last `sed` strips surrounding double quotes.

```bash
VALUE=$(echo "$FRONTMATTER" | grep '^field_name:' | sed 's/field_name: *//' | sed 's/^"\(.*\)"$/\1/')
```